**Can request bodies reach Anthropic's records through a self-hosted Agent Proxy?**

For one kind of traffic they can. Up to the first 4 KB of a request body and up to the first 4 KB of a response body, plus the response status, can be stored when a self-hosted Agent Proxy relays GitHub traffic to Anthropic for Claude Tag. Cleanup is best-effort: Anthropic tries to remove common secret patterns from both bodies and its own added credential values from the response. Requests the proxy simply forwards leave neither body nor status behind. In both cases the stored record is a network event.